**claude.ai and the web Console**

claude.ai and the web Console are the two ways to experiment with Claude listed by a reference answer in the evaluation set of the Claude Cookbook retrieval augmented generation guide, published July 2, 2024. That expected answer named only these two. Following the Quickstart guide to make API calls was not part of it, and in the recorded run the Claude 3.5 Sonnet judge marked a response incorrect for adding that method.